**Q: I want to remap the keys for the `/diff` panel in Claude Code. Do they all go in one context block of my keybindings file?**

No, they're split across two contexts. A context is the label on a binding block in `~/.claude/keybindings.json` that says where its bindings apply. For the diff panel that `/diff` opens in fullscreen rendering, only `app:cycleDiffBase` belongs to the `DiffPanel` context, which is active while the panel is open. The other five actions go in a `Global` block: `app:toggleReplTab`, `app:diffFileListUp`, `app:diffFileListDown`, `app:toggleDiffNoiseFilter` and `app:toggleDiffPreSession`.

Three of those `Global` actions (`app:toggleReplTab`, `app:toggleDiffNoiseFilter` and `app:toggleDiffPreSession`) reach only Claude Code's earlier panel, which `/diff` opens once you disable the built-in `cc-plugin-diff` mod in `/plugin`.